**What is kept from a schema-constrained request**

One part of a Claude structured outputs request normally outlasts the call: the JSON schema, which stays cached for as long as 24 hours after it was last used. Tools marked `strict: true` share the grammar pipeline and get the same treatment. Prompt and response content is gone after the API response, unless legal compliance or combating misuse requires keeping it, or the model has data retention requirements of its own. This arrangement makes structured outputs eligible for zero data retention (ZDR) on a qualified basis, with restrictions on Covered Models.